A memory version in a memory store (beta) and a client secret saved as a vault credential both belong to Claude Managed Agents (beta), yet different keys can protect them. The secret, like an OAuth token, stays under Anthropic's key, is write-only, and never appears in an API response. The memory version can be encrypted with the customer's key, as can memories, dreams (research preview), sessions, session events, webhooks, environments, and agent configurations. Claude Platform provides that coverage through customer-managed encryption keys (CMEK).